Running a Model Context Protocol (MCP) working group, Diego has been tracking who belongs in a private spreadsheet. A newcomer complains that her Discord role and her GitHub team membership still have not appeared.

The spreadsheet is the wrong home for that list. Member lists for MCP working groups and interest groups live in the access repository at github.com/modelcontextprotocol/access. That repository drives both GitHub team membership and Discord roles, so it is where the newcomer's entry needs to go. Keeping the member list and access list in that repository current is a duty of every Lead and of every Facilitator, the name for a Lead in an interest group. Diego should add her to the group's member list in the access repository and maintain it there from now on.